**How can I tell whether my organization qualifies for project tags?**

*New to this. We're on Claude Enterprise, and finance wants Claude spend split by cost code. I read that only "eligible" organizations can set project tags by API. How do I check?*

Read the Claude Help Center article "Track spend by cost code with project tags", at https://support.claude.com/en/articles/18251257-track-spend-by-cost-code-with-project-tags. That's where to find out whether your Claude Enterprise organization is eligible for the Admin API for project tags, which is in beta.

A project tag is what finance is asking for: a label on a claude.ai project, for example `cost_code` with the value `CC-4410`, that reports use to total usage and cost. If the article shows that you qualify, you have access already and don't need to turn anything on.